How should a developer word a concern about a colleague's tests? The product is a podcast show-notes generator on the Claude API, and the colleague chose the lowest-scoring episodes as the cases to tune the prompt on.

A useful eval audit finding has three parts: what was observed, why it might matter, and one concrete change. Here it could read:

"Something worth looking at: the train slice appears to be the cases with the worst baseline scores. Cases picked that way tend to improve on re-run by chance alone, which shows up as a healthy train gain with a flat held-out set. You might consider re-drawing the split at random, stratified by `tags[0]`."

The train slice is the portion used for tuning, and the held-out set is kept aside for checking. The finding stops at that single suggestion, and the eval's owner decides whether to make the change.